**Effort and the token trade-off**

Effort governs a single quantity on Claude Platform: the number of tokens Claude spends on a response. Adjusting it is a trade, with thoroughness on one side and token efficiency on the other. A developer who moves effort toward efficiency gives up some thoroughness in exchange for fewer tokens spent, while one who favors thoroughness accepts that the response uses more tokens.